A public library's shelf-audit tool asks its agent to check thousands of catalog entries in bulk. The developer confirmed that the session had only one other job open, yet the new job never appeared, and his script sat waiting for it to finish.

Staying within the published numbers doesn't guarantee a start. Dynamic workflows in Claude Managed Agents (beta) are runs an agent starts for work with many pieces. Their stated limits cover threads working at once, threads over a run's life, run lifetime and open runs per session, but the server also limits workflows in other ways.

A workflow that the server refuses at the start gets a `workflow_run.error` event and no run. The script must therefore watch for `workflow_run.error` as well as for a run ending. A run that does start and later goes over one of these other limits ends with `result.error.type: "unknown_error"`.